The credential archive endpoint of Claude Managed Agents vaults (beta) acts on a single stored credential:

```
POST /v1/vaults/{id}/credentials/{cred_id}/archive
```

Calling it purges the credential's secret payload. The credential key is not removed from view: the `mcp_server_url` of an MCP credential, or the `secret_name` of an environment variable credential, can still be seen on the record. That key is also freed, which allows a replacement credential to be created with the same value.